**`AddSource("Anthropic")`: right name for Claude tracing?**

*C# SDK, OpenTelemetry. Guessed the string from the namespace. Correct?*

No. The namespace is `Anthropic`, but the OpenTelemetry source name for the Anthropic C# SDK's spans is `com.anthropic.sdk.csharp*`. The asterisk at the end is part of the string that you pass to `AddSource`, so copy it too:

```csharp
using var tracerProvider = Sdk.CreateTracerProviderBuilder()
    .AddSource("com.anthropic.sdk.csharp*")
    .AddConsoleExporter()
    .Build();
```

Ordering is the second requirement. The tracer provider, which is the OpenTelemetry object that subscribes to sources and passes their spans to an exporter, has to be registered before the first SDK call that you want traced. Run this block ahead of that first request to Claude.